**A new hire's Mac asks for an admin password on day one**

On her first morning, Amara opens Claude Desktop on her new Mac, and before she has signed in, macOS asks for an administrator's name and password to install an update. Her IT contact, Wes, is puzzled, because he deployed the `.pkg` of Claude Desktop 7.37095.0 or later, which normally gives standard accounts automatic updates with no administrator prompt.

The company's third-party (3P) deployment takes its configuration from the admin console, and that explains it. On Macs with a bootstrap server or the admin console, macOS can ask a standard user until the app has downloaded the server's or console's configuration once for that user. The time before a first sign-in is one example. Wes has Amara sign in, and once the app has downloaded the configuration for her, this cause of the prompt no longer applies.